**I'm pretty new to the Claude API and run simple prompts on Claude Haiku 5.5, Claude Opus 5, and Claude Sonnet 5. Can I turn the reasoning step off on all three?**

You can. That step is called thinking, and all three models do it by default. Sending `thinking: {"type": "disabled"}` in the Messages API request turns it off.

Claude Haiku 5.5 (`claude-haiku-5-5`) and Claude Opus 5 (`claude-opus-5`) add one condition: send it at `high` effort or below. Effort is set in `output_config`, and the qualifying levels are `low`, `medium`, and `high`. On Claude Sonnet 5 (`claude-sonnet-5`), send the same `disabled` value.

A Python example:

```python
import anthropic

response = anthropic.Anthropic().messages.create(
    model="claude-haiku-5-5",
    max_tokens=1024,
    thinking={"type": "disabled"},
    output_config={"effort": "low"},
    messages=[{"role": "user", "content": "Hello, Claude"}],
)
```

Don't reuse this on Claude Sonnet 5.5, where `disabled` returns a 400 error.